**Organization-level Compliance API key (Claude for Government)**

An organization-level key for the Claude for Government Compliance API, the read-only feed of audit events, is created in the organization admin portal. Go to **Settings > Admin API keys** and create a key with **Compliance activity feed** selected. The key returns events for that one organization only. Its scope stays the same regardless of who holds the key.